**How to prepare a long task for a large language model**

This procedure draws on Claude Academy's course "AI capabilities and limitations". Its central term is the context window, which the course describes as a model's working memory: all that the model can pay attention to at the moment, with nothing outside it. The limit is hard-edged.

1. **Size up the job first.** Compare the task with the window before you begin, so that you don't find the limit halfway through a conversation. Material that exceeds it can drop off the edge quietly.

2. **Front-load.** Place what matters most at the start. Placement deserves thought because attention isn't uniform across a long document.

3. **Chunk.** Break large material into pieces and work through them.

4. **Re-supply critical information.** Provide the essential details again as the work continues. Do the same whenever you start over, since a fresh session carries no memory of the last one.

5. **Decide what the model needs from you.** A model's knowledge reflects what showed up in its training data frequently, recently and consistently. It is dependable on mainstream topics and popular languages, and less so when a subject is rare, recent, niche or contested. Ask where your question lies between those ends. Near the mainstream end, the answer has a stronger claim on your trust. Toward the other end, bring your own sources, and count them when you measure the task against the window in step 1.

Steps 2 through 4 are the three context-placement strategies that the course names: front-loading, chunking and re-supplying critical information.